An analyst who wants extra background on a company, beyond what connected financial data platforms provide, can let Claude look on the web while it prepares an investment memo, a workflow built on Claude Enterprise capabilities. The setting to switch on is Web Search, and the step is optional. Someone who cannot find the toggle may be on the new Claude experience, where no such control exists because Claude runs a search on its own whenever one would be useful.